Ravi has the released version of his team's deployment plugin installed in Claude Code, and a patched copy with the same name in a local folder. He is about to uninstall the release so that the two do not clash during testing.

That step is unnecessary. A plugin loaded with `--plugin-dir` or `--plugin-url` is a session-only plugin. When its name matches an installed plugin, Claude Code loads the session-only copy for that session and skips the installed one. Ravi just points `--plugin-dir` at his patched folder.

The installed copy wins in two cases. One is when managed settings lock that plugin name. The other is when you have disabled the session-only copy, which goes by the name `<name>@inline`:

```bash
claude plugin disable <name>@inline
```

If Ravi's patch does not seem to load, those are the two conditions to check.